Late on a Friday, an Anthropic DevRel engineer finishes a launch demo in anthropics/claude-code-playground with Claude Code's help. The files look done, and she wants to know whether any check stands between her and the commit.

One does. The `CLAUDE.md` file of that GitHub repository, which holds instructions for Claude, says: "Run the private repository's pre-flight scan before committing and fix anything it reports." The order matters: the scan comes first and the commit follows. Running the scan is also only half of the instruction, because whatever it reports has to be fixed. The same file describes anthropics/claude-code-playground as destined to be public and asks that every file be treated as already published. For her demo, that means running the private repository's pre-flight scan, fixing each reported item, and then committing.